Before he recommends an add-on to his clients, a freelance bookkeeper likes to see exactly which named operations come with it. He is considering Coupler.io, a plugin in the Claude marketplace on claude.com that connects data from hundreds of data sources and apps for analysis with Claude.

The Coupler.io listing answers him under the heading "Tools," where four tools are named:

```
get-data
get-schema
list-dataflows
get-dataflow
```

Two of the names differ in ways that are easy to miss when he copies them into his notes. `list-dataflows` is plural, and `get-dataflow` is singular. The word in both echoes the "data flows" that, according to the listing, users connect to alongside dashboards. The other two tools are `get-data` and `get-schema`. All four names are lowercase and hyphenated.